The head of customer support at a software company likes the idea of automated email replies but fears answers that quote the wrong plan or skip half the customer's questions. Anthropic's April 2026 article on multi-agent coordination patterns uses a hypothetical system of this kind to illustrate the generator-verifier pattern. The generator agent drafts a response from product documentation and ticket context. The verifier agent then runs three checks: accuracy against the knowledge base, tone against brand guidelines, and whether the response addresses each issue raised. A failed check goes back to the generator with feedback that names the exact problem, such as a feature misattributed to the wrong pricing tier or a ticket issue left unanswered. The generator uses that feedback to revise its reply, and the verifier evaluates the new attempt.